# How to detach a Claude Tag Bundle from a Slack channel with Python

This procedure uses the Claude Tag API (beta, Claude Enterprise organizations only) to take back access given to a Slack channel or workspace. A Bundle is a named set of access for Claude, such as repositories, plugins and credentials, and each place it is attached is a Bundle target. The Enterprise Admin API key in `ANTHROPIC_API_KEY` needs `read:claude_tag` for lookups and `write:claude_tag` for the change.

**1. Look up where the Bundle is attached.** That lookup supplies the target's ID, which starts with `btgt_`, and reveals any other attachments of the same Bundle.

**2. Send both IDs.** The request takes the target's ID first and the Bundle's `capp_` ID as `bundle_id`:

```python
client = anthropic.Anthropic()

deleted_target = client.beta.organization.claude_tag.bundles.targets.delete(
    "btgt_011CZkZpBv9yQd6wKhAr8MnU1CZkZwPd5fSj8tMxUr3ZcH",
    bundle_id="capp_011CZkZjLP1cWxj5EtMmdgbq",
)

print(deleted_target.bundle_target_id)
```

**3. Read the confirmation.** The type is `bundle_target_deleted`, and the removed target's ID appears in two fields, `bundle_target_id` and `id`:

```json
{
  "type": "bundle_target_deleted",
  "bundle_target_id": "btgt_011CZkZpBv9yQd6wKhAr8MnU1CZkZwPd5fSj8tMxUr3ZcH",
  "id": "btgt_011CZkZpBv9yQd6wKhAr8MnU1CZkZwPd5fSj8tMxUr3ZcH"
}
```

**4. Consider the attachments that remain.** Each delete call removes a single attachment. When the Bundle is also attached to the channel's workspace, Claude still has its access in that channel through the workspace target.

**5. Allow for sessions in progress.** Claude Tag notifies running sessions in the channel or workspace that their access changed. Those sessions might nonetheless hold on to the Bundle's plugins and instructions.